**My upload helper guesses a MIME type for every file before sending it to Claude's Files API, because I remember that being mandatory. Can I rip that logic out?**

You can, once the upload no longer sends the `files-api-2025-04-14` beta header. Without the header, `Content-Type` on the uploaded file part is optional, and the Files API detects the type when you omit it. Your memory matches the beta behavior: requests that carry `anthropic-beta: files-api-2025-04-14` must set `Content-Type` on the file part.

Check which mode you are in before deleting the helper, since earlier SDK releases send the header from `client.beta.files` automatically. Setting the type explicitly also remains useful, for example to upload a .csv or .md file as `text/plain`.